**Hi! I keep reading about Claude features you can try early. Is that a separate npm package or a special build of the TypeScript SDK?**

Neither: for most of them, the client you already have is enough. Beta features are Claude API features offered before general release so that developers can test them and give early feedback. In the Anthropic TypeScript SDK, the client's `beta` property gives access to most of them, for example through `client.beta.messages.create()`.

To switch on a particular feature, add its beta header, the string that identifies the feature, to the `betas` field when you create the message. For context editing, the field looks like this:

```typescript
betas: ["context-management-2025-06-27"]
```